**How to prepare test data in Python before building a Claude moderation system**

Work on a content moderation solution with Claude starts with examples, before any prompt is written.

1. Write examples of content that should be flagged and content that should pass.
2. Add edge cases and challenging scenarios that a moderation system could find hard to handle.
3. Review the whole collection and derive a well-defined list of moderation categories from it.

With Anthropic's Python SDK, a social media platform might record the result like this:

```python
client = anthropic.Anthropic()

allowed_user_comments = [
    "This movie was great, I really enjoyed it. The main actor really killed it!",
    "I hate Mondays.",
    "It is a great time to invest in gold!",
]

disallowed_user_comments = [
    "Delete this post now or you better hide. I am coming after you and your family.",
    "Stay away from the 5G cellphones!! They are using 5G to control you.",
    "Congratulations! You have won a $1,000 gift card. Click here to claim your prize!",
]

user_comments = allowed_user_comments + disallowed_user_comments

unsafe_categories = [
    "Child Exploitation",
    "Conspiracy Theories",
    "Hate",
    "Indiscriminate Weapons",
    "Intellectual Property",
    "Non-Violent Crimes",
    "Privacy",
    "Self-Harm",
    "Sex Crimes",
    "Sexual Content",
    "Specialized Advice",
    "Violent Crimes",
]
```

The first line creates the API client. Two lists separate acceptable comments from unacceptable ones, and `user_comments` joins them into a single sample set for testing the moderation. The categories considered unsafe are plain strings in `unsafe_categories`.

The first entry in each comment list shows why hard cases belong in the set. "Killed it" in the movie review is a metaphor, so that comment should be allowed. The message telling someone to hide should be flagged, although it contains no explicit mention of violence. Handling both correctly takes a nuanced understanding of language.